**Q: New to this, sorry! In the Claude Agent SDK email-agent demo my action has both a label and a description, but the button's text is only one of them. Also, why would it turn into three dots?**

Both behaviors are by design in the `ActionButton` component of the demo's Actions Specification (v2). The button's visible text is `action.label`. The description goes into the button's `title` attribute, through `title={action.description}`.

The dots come from the optional `loading` prop. While it is true, the button is disabled and displays "..." in place of the label:

```typescript
disabled={loading}
```

```typescript
{loading ? "..." : action.label}
```

When `loading` is false or isn't passed at all, the button is clickable and shows its label.